**Writing an on-call runbook: what goes under "`unauthorized_client` at code exchange" for signing in with Claude?**

Give it two branches. The code exchange is the request that trades an authorization code for tokens.

1. **Offline access was turned off.** The person approved a request with the `offline_access` scope, and the **Offline access** setting on the app's **Permissions** tab was switched off afterward. Turn it back on, then send the same authorization code again. This refusal doesn't use up the code, but the retry has to happen before the code expires.
2. **Any other cause.** Contact your Anthropic account team.

Add a note that signing in with Claude is a Beta Service, whose behavior can change during the beta.